**Attachments that stop a request**

Students using a lecture-review app upload a recording or a slide handout and ask for a summary. The app, built on an official OpenAI SDK, adds these uploads to the message as content parts. Typed questions reach Claude without trouble, but every upload ends in a 400 error.

The OpenAI SDK compatibility layer for the Claude API supports neither audio nor file inputs. A request is rejected with a 400 error when it includes an `input_audio` content part or a `file` content part. This differs from most other unsupported fields, which the layer ignores without an error.

For the trial, the developer should leave both part types out and send text, such as a transcript that the app already has. For PDF handouts, PDF processing is part of the native Claude API's feature set.